**I've been hand-coding the ask-Claude, run-the-function, send-the-result-back cycle in Python for a while. Can I delete that loop?**

You can hand it to the tool runner, which lives in the beta namespace of the Anthropic Python SDK as `client.beta.messages.tool_runner()`. It handles tool calls automatically, and you iterate over it:

```python
from anthropic import Anthropic, beta_tool

client = Anthropic()


@beta_tool
def get_weather(location: str) -> str:
    """Get the weather for a given location."""
    return "68°F and sunny"


runner = client.beta.messages.tool_runner(
    max_tokens=1024,
    model="claude-opus-5-6",
    tools=[get_weather],
    messages=[{"role": "user", "content": "What is the weather in SF?"}],
)
for message in runner:
    print(message)
```

Each pass through the `for` loop sends one API request. When the response contains a call to a tool from the `tools` list, the runner executes that function, and the result goes back to the model in the following iteration.